**Getting a VOD channel registration report from Zoom Events**

An app that wants the registration report for a Zoom Events on-demand video (VOD) channel uses the Get VOD channel registration report API. Two classic OAuth scopes list it, and neither lists any other API, according to the scopes reference in the partner-built Zoom plugin for Claude. Those scopes are `zoom_events_vod_reports:read` and the admin variant, `zoom_events_vod_reports:read:admin`.